sec-default, the security mod that ships inside Claude Code for organizations, remembers each input the model sends in a call, in any loop, for the newest 256 calls. The memory starts at the moment the input is whole. The engine informs the built-in copy of sec-default through a `tool.call` that runs nothing. That notice is raised beneath `turn.step`, which puts it ahead of `session.append` and makes it happen in a fork too, and it is also raised as a replayed call starts. The record exists so that a mod a person installed cannot carry out the model's call before it is allowed.